The Claude apps gateway's device-authorization and token endpoints must be reachable without redirects. Claude Code does not follow redirects on requests to those endpoints. A load balancer or ingress rule that redirects them, such as an HTTP-to-HTTPS rewrite or a host-canonicalization rewrite, breaks both sign-in and token refresh for developers.